**What Max 20x and Max 5x are called now**

Subscribers who knew their Claude plan as Max 20x now see it named Ultra, while those on Max 5x now have a plan named simply Max. Anyone unsure which one applies can find it under their subscription on claude.ai. The choice between the two doesn't change what Claude Code offers, because its feature set is identical on both plans.